Mireille, an engineering manager, opens the monthly cloud invoice and sees a total well above last month's. Her usual response is to message four team leads and wait two days for guesses. She wants three answers in one document: which lines went up, what caused the rise, and whose job it is to deal with each one.

Claude Academy has a use case for this, titled "Find the cloud cost anomaly." It is an Engineering workflow that runs in Claude Cowork and is listed at 10 minutes. The result is a report covering where the bill jumped, why it jumped, and who owns the fix.

To follow it, Mireille connects the tools Claude should use, gives Claude access to a folder holding her billing files in the Claude desktop app, and runs a prompt comparing this month's AWS costs with the trailing three-month average.